A seller who wants to work with accounts, opportunities, and pipeline inside Claude, while staying under the Salesforce permissions they already have, has a plugin made for that purpose. It was built with Salesforce, and the Claude changelog listed it as available in beta on September 15, 2026. The plugin is called Salesforce in Claude.